**Q: I'm new to Zoom's Windows Video SDK and keep seeing "RTMS" in the delegate. What does it stand for, and what events do I get for it?**

RTMS stands for Real-Time Media Streams. The `IZoomVideoSDKDelegate` interface, through which the SDK notifies your app of events, has two callbacks for it. `onRealTimeMediaStreamsStatus` is called when the RTMS status changes and receives a `RealTimeMediaStreamsStatus`. If RTMS fails, `onRealTimeMediaStreamsFail` is called instead with a `RealTimeMediaStreamsFailReason`. The Zoom plugin's delegate methods reference lists RTMS among the additions that grew the callback count in SDK v2.4.x.

```cpp
void onRealTimeMediaStreamsStatus(RealTimeMediaStreamsStatus status) override {
    // RTMS status changed
}

void onRealTimeMediaStreamsFail(RealTimeMediaStreamsFailReason failReason) override {
    // RTMS failed
}
```